An orchestrator, in Claude multimodel design, is a frontier model that keeps control of the loop and hands off the bulk work. Its own jobs are three: plan, dispatch the pieces, and synthesize the results. The design suits work that fans out over files, documents or cases that are truly independent of one another, and it suits such work best when the total exceeds one context window. What you spend on the frontier model grows with how difficult the pieces are to coordinate.